An engineer maintains a lab assistant built on Claude, and her script crashes mid-conversation whenever Wolfram Alpha answers a lookup with anything other than success. She would like the conversation to carry on. The Claude Cookbook recipe "Using the Wolfram Alpha LLM API as a tool with Claude" (April 3, 2024) treats an unsuccessful status code as text to return. Its Python function `wolfram_alpha_query`, which calls the Wolfram Alpha LLM API, ends like this:

```python
response = requests.get(url, timeout=30)
if response.status_code == 200:
    return response.text
else:
    return f"Error: {response.status_code}: {response.text}"
```

With HTTP status 200, the function returns the computed response body. With any other status code, it returns a string holding the code and the response body rather than raising an exception. The application passes that error string back to Claude as the tool result, in the same way as a successful answer.